**Q: MCP resource subscriptions without sessions: how long do they last?**

SEP-2567 doesn't settle that. The Model Context Protocol (MCP) proposal, created on 2026-03-11, observes that in session-based MCP a resource subscription's lifetime was tied to the session's lifetime. It then points to SEP-2575, which introduces `messages/listen` as the delivery channel for server-to-client notifications. SEP-2567 explicitly does not re-examine subscription lifetime under that model, and it counts subscriptions among the topics handled by other proposals, keeping its own scope to application state and mutable list endpoints. For authoritative requirements on subscriptions, use the current MCP specification and its changelog, since SEP-2567 is preserved as a record of the design as accepted.